**Q: With Claude Managed Agents, I can go back to an earlier setup if an edit makes my agent worse, right?**

That is right for new sessions. Claude Managed Agents (beta) saves every change to an agent as its own version, and new sessions can be pointed back to a previous version. Carl Johnson, a sales development leader at Anthropic, wrote on September 30, 2026 that versioning made iteration less expensive for the team building Anthropic's buying agent, its chat agent for prospective customers. The team was on v7 about a week into internal testing and kept shipping prompt changes weekly after launch. When needed, it could easily point new sessions back to an earlier version.